**`pluginSuggestionMarketplaces`**

`pluginSuggestionMarketplaces` is a Claude Code managed settings key that holds the names of plugin marketplaces allowed to produce plugin suggestions. An administrator adds a marketplace's name to this allowlist. Until that happens, users in the terminal see no suggestions from the marketplace, even if its `marketplace.json` already declares `relevance` blocks with matching signals. Marketplaces other than the official Anthropic one need their source declared in managed settings as well.

```json
"pluginSuggestionMarketplaces": ["your-marketplace"]
```